An agent that tidies a photographer's cloud storage uses the storage vendor's SDK, and the SDK looks for its key in an environment variable. The developer's workaround was to paste the key into the system prompt and tell the agent to export it first.

Claude Managed Agents has a better place for it. On June 9, 2026, vaults, which hold credentials for agents, added support for environment variable credentials. They were built to securely inject secrets into the agent's sandbox for CLIs, SDKs and other services that authenticate through environment variables, which is how this storage SDK works.

The developer stores the key in a vault as an environment variable credential and removes it from the prompt. A later addition, on June 30, 2026, was the `injection_location` setting, which controls whether the value is substituted at egress into outbound request headers, the request body, or both.